**Checking which models can run under automatic review**

Tomás administers an internal coding assistant built on the Claude Agent SDK. He plans to add a dropdown with several models, and he assumes that every choice will keep the same arrangement, in which a second model screens risky commands so that staff are not prompted.

That arrangement is auto mode, the permission mode `auto`, where a classifier model reviews actions such as shell commands and network requests before they run. It is not available everywhere: auto mode has requirements for both the model and the provider, and some models are not supported.

Tomás should check each dropdown entry and his provider against those requirements. With an unsupported model active, a request for the mode fails with `Cannot set permission mode to auto: auto mode unavailable for this model`. On Claude Code v2.1.299 or later, switching an auto mode session to such a model changes it to `default` mode.